A developer maintains a nightly Java job that writes product descriptions for an online furniture shop. The job sends a warm-up request to Claude at startup and configures its monitoring afterwards, and she wants the warm-up request to appear in the timing records too.

Order matters for OpenTelemetry tracing in the Anthropic Java SDK. The tracer provider, the OpenTelemetry object that produces spans (timed records of operations) and hands them to an exporter, must be registered before the first call that should be traced. She moves the registration to the top of `main`, above every Claude API call:

```java
var tracerProvider = SdkTracerProvider.builder()
    .addSpanProcessor(SimpleSpanProcessor.create(LoggingSpanExporter.create()))
    .build();
OpenTelemetrySdk.builder()
    .setTracerProvider(tracerProvider)
    .setPropagators(ContextPropagators.create(W3CTraceContextPropagator.getInstance()))
    .buildAndRegisterGlobal();

var client = AnthropicOkHttpClient.fromEnv();
// the warm-up request and all later calls go here
```

The warm-up request now runs after `buildAndRegisterGlobal()`, which satisfies the rule.